Engineers at a machine shop upload crowded part drawings and screenshots of their web-based quoting system, and an assistant reads off dimensions and field values. Running on Claude Opus 4.8, it occasionally misreads a packed corner of a drawing, and the developer is also watching how many tokens each answer takes.

Moving the assistant to Claude Fable 5 targets both concerns. On dense technical images, web applications, and detailed screenshots, Claude Fable 5 interprets the content with substantially higher accuracy than Claude Opus 4.8. It often does so while using fewer output tokens, though "often" is not a guarantee for every image.

The shop's drawings fall under dense technical images, and the quoting screens are detailed screenshots of a web application, so both inputs are kinds where Claude Fable 5 shows this improvement.